**Worktree sessions on SSH and WSL hosts**

Worktree sessions in Code on SSH and WSL hosts were tightened in Claude Desktop v5.1231.0 (2026-11-10). A folder whose `.git` Git can't use was from then on refused in most cases, and the card stated the reason. Before that release, a session on such a folder started anyway, without a worktree.